**What does OffDeal's internal eval actually test?**

It scores the accuracy of Archie, the general-purpose agent that the investment bank OffDeal built on the Claude Agent SDK. The benchmark consists of complex, multi-part M&A queries executed over real production data, and those queries often span 10 million to more than 100 million tokens of deal context. Each test case is evaluated against actual deal outcomes and human-verified data. This is the benchmark on which Anthropic's case study reports OffDeal's score rising from 25% to 85% after the firm switched to the Claude Agent SDK and refined its MCP design and prompting.